Each time she returns to a conversation on claude.ai, Leila, a field ecologist, pastes in a recap of the experiments she and Claude discussed earlier, worried that they have been forgotten. Within one ongoing chat, Claude reads the whole conversation each time, so it keeps track of earlier work. For that reason the Claude Academy course AI Fluency for Scientists (beta) has learners use a single chat for most of its lessons, letting Claude follow their work and their five experiments. One exception applies: when a chat gets very long, Claude works from a summary of the earlier parts.